On the Enterprise Frontier Safeguards (EFS, in beta) application form, **From a platform's link** identifies an applicant that came through a link from its software vendor. The form in Anthropic's Verification Portal may ask how the company is applying, and if it does, this is the answer for a company that uses Claude inside a vendor's product and opened that vendor's link. The word "platform" means the vendor, because the portal calls a vendor a platform or partner.